A person who used AI in a piece of work may want to disclose that use in a transparent and specific way. Claude Academy's AI Fluency collection, which teaches how to work with AI effectively, has an entry devoted to creating such disclosures. Its title is "Writing an AI diligence statement".